**Don't make a quick lookup sit behind a wait**

Claude's response asks for a database lookup and also calls `wait` for a slow async job. Since the Claude API takes the answers to both in one message, pausing on `wait` would keep the lookup's first result from Claude for the whole pause. The same reasoning applies if the companion is an MCP connector call or a server tool call lacking a result. Leaving `wait` unanswered for a while is known as holding, and here you shouldn't do it.